**My colleague insists that re-running setup on our Claude Enterprise MCP tunnel always needs a fresh token. The cert renewal is asking for setup. True?**

Only in one of two cases. When renewal logs `run init first` or `setup did not finish the change to a new CA`, check who created the certificate authority (CA). If the tunnel's setup component created it, your colleague is right: run setup with a new token. If your team created the CA, just run setup again, and no token is needed. In both cases, run the renewal once more afterward. Don't be surprised if it skips, because it does that when setup has already issued a new certificate.